Somewhere in a two-hour recorded Zoom planning session, the head chef explained why the restaurant was switching fish suppliers. The general manager wants to hear that explanation again, and he doesn't want to drag the playback slider back and forth hunting for it.

The Zoom for Claude connector, found in the Claude marketplace, addresses this directly. Its listing states that users "can ask questions to quickly locate the exact moment a topic was discussed in a meeting recording". The manager therefore asks a question about the topic, such as "When did we talk about changing fish suppliers in the planning session?" The feature concerns meeting recordings, which fits his case because the session was recorded. The connector also gives access to playback links and transcripts, so he can watch or read the passage once it is located.